The Uber Eats plugin for Claude is described in its Claude marketplace listing as a way to search and browse restaurants and dishes near the user in order to find a meal. The same listing presents food delivery to the user's doorstep, drawn from thousands of restaurants. By the listing's account, those restaurants include both local ones and national ones.